File permissions and directory existence are two checks for a plugin that fails to load in the Claude Agent SDK. The permissions check confirms that the plugin directory is readable. The existence check confirms that the directory named in `path` is really there, because the SDK skips a nonexistent path and leaves that plugin out of the init message's `plugins` list while the session continues.